# Design note: network dependencies of Claude Code server-managed settings

Server-managed settings (Claude for Teams and Claude for Enterprise) reach Claude Code over a connection to `api.anthropic.com`, at startup and then hourly. A rollout should plan for three network questions.

**Availability.** By default, an API outage is absorbed by the local cache: unexpired cached settings apply, subject to some exceptions. When the cache has expired or doesn't exist, sessions on a saved Team or Enterprise claude.ai login usually fail to start. Any session that does start may run with no server-managed settings until a later fetch succeeds.

A stricter mode exists. With `forceRemoteSettingsRefresh: true`, the CLI exits at startup when the API is unavailable, whether or not a cached copy is present. Clients signed in through a Claude apps gateway, a self-hosted gateway that serves managed settings instead of `api.anthropic.com`, exit in the same way. Only `claude auth` subcommands are excepted. The cost of the strict mode is that developers can't start the CLI during an outage.

**Integrity.** The client applies what it receives. If TLS validation is disabled, or if traffic is intercepted or redirected, the delivered settings can be altered on the way to the client.

**Reachable organizations.** Claude Code delivers no settings to an account outside the managed organization. To control at the network level which organizations users can access with credentials supplied by the client, administrators can enforce Tenant Restrictions, described in the Claude Help Center.